**Design note: a token-aware request layer for a tool-using C# service on the Claude API**

Our service calls `claude-opus-5-6` through Anthropic's C# SDK and sends tool definitions with its requests. This note records how the request layer measures input and where it can ask for prompt caching.

*Measuring input.* The layer exposes a counting step built on `client.Messages.CountTokens`. The call is awaited, yields a `MessageTokensCount`, and the figure we want is `InputTokens`.

```csharp
MessageTokensCount result = await client.Messages.CountTokens(new MessageCountTokensParams {
    Model = "claude-opus-5-6",
    Messages = [new UserMessageParam { Content = "Hello" }],
});
long tokens = result.InputTokens;
```

*Two tool types.* Counting and creating do not share a tools type. The create request, `MessageCreateParams`, types its `Tools` with the `ToolUnion` union. The count request, `MessageCountTokensParams`, uses `MessageCountTokensTool` instead. We therefore give the layer one builder method per request class and depend on the compiler to report a mismatch when the distinction matters.

*Caching options.* Prompt caching is not limited to system prompt text blocks. A tool definition has its own `Tool.CacheControl`, and the request has `MessageCreateParams.CacheControl` at its top level. The layer makes the location configurable so that either can be tried.

*Observability.* After each created message the layer records `response.Usage.CacheCreationInputTokens` and `response.Usage.CacheReadInputTokens`, the two fields used to verify cache hits.